A furniture retailer's e-commerce manager, Tom, is cautious about letting an AI assistant touch his live product feed. He wants help spotting rejected items and adjusting prices, but he does not want anything altered without his sign-off.

The listing for Google Merchant Center by Markifact, a plugin in the Claude marketplace, speaks to that worry. It says Markifact's Google Merchant Center MCP, the connection that links Claude to Merchant Center, finds disapproved products and updates products, promotions and shipping. It also reports on product performance, price benchmarks and best sellers. On the question of control, the listing states: "Every change waits for your approval." By Markifact's description, then, an edit to a sofa's price or a new shipping setting would be held until Tom approves it.